**Q: My understanding is that `review-document` in the GC AI plugin for Claude can handle several contracts, not just a single one. Correct?**

Correct. In the GC AI plugin for Claude, `review-document` reviews one or more documents against a GC AI playbook and then summarizes the findings, so a single contract and a group of contracts are both within its description. The plugin's listing in the Claude marketplace says to use it when you want a contract or document checked, redlined, or run through a review playbook in your GC AI knowledge base.